A hospital IT analyst finds that a broad staff search can produce a huge response. Chopping the text at a fixed length would break the JSON and make the next page start in the wrong place.

The search tool in the MCP TypeScript SDK v2 example of Anthropic's mcp-builder skill (anthropics/skills repository) returns fewer users instead, with `CHARACTER_LIMIT = 25_000`:

```typescript
let users = data.users;
let result = render(users);
while (users.length > 1 && result.text.length > CHARACTER_LIMIT) {
  users = users.slice(0, Math.ceil(users.length / 2));
  result = render(users);
}
```

`render` builds the page and its text. The list is halved and re-rendered while more than one user remains and the text is too long, so `next_offset` points at the first user left out. JSON mode returns the page as `structuredContent` plus its JSON text. Markdown mode returns only text, and an empty result suggests "Try a shorter or different query."